A site reliability engineer gave Claude Code careful instructions at the start of a session, then pasted logs back and forth for an hour. The debugging chatter is eating space, and starting over would mean retyping the instructions.

Claude Code's rewind menu can compress only part of a conversation. He runs `/rewind`, selects the prompt where the debugging began, and chooses **Summarize from here**. The conversation from that point forward becomes a summary, which frees context window space and leaves his opening instructions intact.

The opposite case has its own action. **Summarize up to here** compresses the conversation before the selected point and keeps later messages intact, which suits a session whose recent messages matter most. With either action, a **Summarized conversation** marker appears where the compressed messages were.